A developer calling Claude on Amazon Bedrock (bedrock-runtime) may want to add a system instruction late in a conversation while keeping the cached prompt prefix intact. The feature for this is mid-conversation system messages, written as `{"role": "system"}` entries inside `messages`. The choice of Bedrock interface matters here: Converse lacks the feature, and Messages API requests that use it on bedrock-runtime have to go through InvokeModel.